# Review: a Claude Tag routine request, before and after

A teammate drafted this message to create a routine, a scheduled job that Claude Tag runs from a Slack channel. The draft is meant for the public channel #data-eng.

```text
@Claude every weekday at 9am, check open pull requests in acme/data-pipeline, post the status in #leads-private, and DM each author.
```

**No timezone.** Schedules run in UTC, and "9am" alone makes Claude use the timezone on the sender's Slack profile. Name one, then send `@Claude !scheduled` to check the result, which is shown in UTC.

**Private destination.** Claude won't post a channel job's output into a different channel that is private or externally shared, or into a DM or group DM. Another public channel in the same workspace works when two conditions hold: the job's own channel is public, and Claude has been added to the target. The post carries a label naming the channel it came from.

**Direct messages.** Claude doesn't message people directly, so that clause has to go. The person who sets up the routine gets a completion or failure notice if their Slack and Claude accounts are connected.

**Repository access.** This part is fine as long as interactive requests already reach the repository. Jobs use the channel's connections, and work on a github.com repository goes through the GitHub connection that your admin configured for interactive use.

The revision targets the public #eng-status, where Claude has been added:

```text
@Claude every weekday at 9am Pacific, check open pull requests in acme/data-pipeline and post a one-line status per item in #eng-status.
```

Plan a follow-up for daylight saving changes. The UTC time is fixed, so 9am Pacific becomes 10am when clocks go forward or 8am when they go back, until someone asks Claude to reschedule it.